**Forms from local MCP servers in Claude Desktop**

Forms from local MCP servers listed in `managedMcpServers` were added in Claude Desktop v20.12914.0 (2026-12-31) for third-party (3P) deployments. If a server asked a question during a call, users could now answer it, though the first such call could fail. Each session that used the server then ran its own copy. For a server that can run only once at a time, the administrator should block the tools that ask questions in `toolPolicy`.